**Is `coworkEgressAllowedHosts` the same thing as `allowedEgressHosts`?**

*Hi all, I inherited our Claude Desktop on third-party (3P) configuration and found `coworkEgressAllowedHosts` in it. A colleague says it's a leftover and I should rename it everywhere. Is she right?*

Only partly. `coworkEgressAllowedHosts` is the earlier name of `allowedEgressHosts`, the egress allowlist that Web Fetch requests in the Claude tab are checked against. The earlier name is still the one to use in two cases: on a Claude apps gateway, and on Claude Desktop versions before 19.28495.0. So check where the setting lives and which version your devices run before renaming. Outside a gateway, on 19.28495.0 or later, the key is `allowedEgressHosts`.